A woman who runs a small sign-printing shop once paid for a list of possible customers. It sat in a folder and nobody ever phoned a single name on it. Before trying again with an AI assistant, she wants to know whether anyone has thought about why such lists fail.

Anthropic's Small Business plugin, kept in the GitHub repository anthropics/knowledge-work-plugins, includes a skill called lead-finder that builds prospect lists for small business owners. Its reference file `small-business/skills/lead-finder/reference/gotchas.md` is devoted to her question. It describes "failure modes that produce a list nobody calls, or worse, one that damages the owner." The entries cover asking owners to describe their ideal customer, oversized lists, fabricated email addresses, invented buying signals, unapproved CRM writes, dead companies, and stalling when the data provider Apollo isn't connected. Each entry explains why the failure matters and contrasts a bad response with a good one.